`agent_` and `sesn_` are the prefixes of two kinds of ID in Claude Managed Agents (beta). The first marks an agent, such as the value of `agent.id` after `client.beta.agents.create` in the Python SDK. The second marks a session created for an agent. Event calls such as `client.beta.sessions.events.send` take the session's ID, so a Python client holds a value of this form:

```python
session_id = "sesn_..."
```